**Q: Am I right that Anthropic's clinical-trial-protocol skill scales trial monitoring to risk instead of giving every study the same treatment?**

Yes. The clinical-trial-protocol skill in the anthropics/healthcare GitHub repository has Claude draft Section 10.7, Clinical Monitoring, around a risk-based approach. Monitoring intensity is set by the study's risk level, following the FDA guidance "Oversight of Clinical Investigations — A Risk-Based Approach to Monitoring".

The monitoring plan can use on-site monitoring, central monitoring, or both. On-site monitoring means visits to the study site, while central monitoring is remote review of the electronic case report form data. The skill's README describes its protocols as preliminary drafts that need professional consultation.